Shoppers chatting with a bicycle store's parts-matching agent occasionally see "something went wrong" on a follow-up question. The logs show a 400 error, always after the conversation has used up its spending allowance.

That is how Claude Managed Agents (beta) treats a session at or over its budget. An event that would begin new work, such as the shopper's `user.message`, is rejected, and the error names the events that are still allowed. There are four, and all of them settle work already in progress:

- `user.tool_confirmation`
- `user.tool_result`
- `user.custom_tool_result`
- `user.interrupt`

Retrying the message won't help while the session remains at its cap. The store's back end should watch for the session going idle with `stop_reason` set to `budget_reached`, hold the question, and change or remove the budget with a session update before sending it. Removal cannot be undone for that session.